**`--allowedTools` in the PR code review example**

The `--allowedTools` list in the Claude Code Base Action's PR code review example names two exact Bash commands, `git diff --name-only HEAD~1` and `git diff HEAD~1`, followed by the tools `Read`, `Glob`, `Grep` and `Write`. This differs from many other examples in the same README, which allow all git commands with the pattern `Bash(git:*)`. The flag reaches the Claude CLI through the `claude_args` input:

```yaml
claude_args: '--allowedTools "Bash(git diff --name-only HEAD~1),Bash(git diff HEAD~1),Read,Glob,Grep,Write"'
```